Scanning his repository's history, Dmitri spots a new line at the bottom of recent commits: `Co-Authored-By: Claude Code`. He points Claude Code at a third-party model through a custom `ANTHROPIC_BASE_URL`, and he wonders where the wording came from.

That line is the commit trailer, the co-author credit at the end of a commit message. Claude Code 2.1.251 (August 28, 2026) changed the default trailer for cases where the active model isn't a recognized Claude model. In those cases the default became:

```
Co-Authored-By: Claude Code
```

A third-party model behind a custom `ANTHROPIC_BASE_URL`, as in Dmitri's setup, is one such case. The change covered only unrecognized models. Dmitri has a script that counts assisted commits by matching the trailer, so he adds this exact string to its patterns.